**Q: Anything in Claude Code that helps with designing charts?**

There is a skill for that, `/dataviz`, added in Claude Code 2.1.198. It provides design guidance for charts and dashboards, and it includes a runnable color-palette validator, so checking a palette is something that can be executed rather than only read about. It is a slash skill, called by name:

```
/dataviz
```

Since 2.1.198 is the release that introduced it, that is the version to check against if you don't see the skill in your installation.